A guided-meditation app streams scripts from Claude and tries to print `$event->delta->text` on every pass of its PHP loop, assuming each item holds a few words. The developer needs a dependable way to pick out only the ones that do.

The Anthropic PHP SDK identifies them by class, with two `instanceof` checks. The first tests the event: `RawContentBlockDeltaEvent` carries a delta, meaning a fragment of content. The second tests the event's `delta` property: `TextDelta` means the fragment is text.

```php
use Anthropic\Messages\RawContentBlockDeltaEvent;
use Anthropic\Messages\TextDelta;

foreach ($stream as $event) {
    if ($event instanceof RawContentBlockDeltaEvent && $event->delta instanceof TextDelta) {
        echo $event->delta->text;
    }
}
```

These imports fit streams from `$client->messages`. If the app streams from `->beta->messages`, both checks use the `Beta`-prefixed event and delta classes from `Anthropic\Beta\Messages` instead.